**Our organization is on zero data retention, and my in-browser prototype can't reach the Claude API. It gets a 401. Are those related, and which header am I missing?**

They're related if the message reads `CORS requests are not allowed for this Organization because of custom retention settings`. That ending appears only for data retention arrangements, and zero data retention (ZDR) is one. Every other organization or workspace setting that blocks browser requests produces the ending `because of its settings`.

No header is missing. Despite the 401 status, your credential is not the problem, and no edit to the browser request gets past the block. Route the prototype through your own back end: the page calls your server, and your server sends the request to the Claude API.